**Sending Claude Desktop's log zip file for SSH help**

Claude Desktop's log zip file goes to whoever manages the remote machine when you need help with a failing SSH session. Desktop saves the file in your Downloads folder after you select the show-logs item under **Help > Troubleshooting**. Tell the recipient which host failed and when, because the logs may not name the host. Review the files first, as they can include names and other details from your environment.